Remote MCP servers are described by Anthropic as a lower-maintenance alternative to local servers for Claude Code users. An MCP server exposes tools and resources that Claude Code can access. To connect a remote one, the user adds the vendor's URL to Claude Code, with no manual setup required. The vendor then handles updates, scaling and availability. Anthropic gave this description on June 18, 2025, noting that developers could focus on building instead of managing server infrastructure.